# Troubleshooting: a change landed with no human review under Claude Approvals

**Symptom:** the **Claude Approvals** check is required in GitHub and the policy, the repository file that says who must approve, is enforced. A change still reached the default branch without a person reviewing it.

**Was there a pull request?** Commits pushed directly to the default branch never receive the check. Require pull requests for that branch in GitHub.

**Did the check end neutral?** GitHub counts neutral as passing. This happens when no rule covers the changed files, or when a pull request was open during observe mode and kept that neutral check. Rerun the check on such pull requests before they merge or join a merge queue.

**Who filled the seats?** Seats are the approvals that a rule asks for. Look for:

- `seats: 0`
- `seats: 1`, which the author can fill
- a `from` list that admits bots
- a machine user, meaning a user account driven by a script or an agent, which can count as a person
- a `reuse` that keeps seats after a push

**Did a classifier decide the outcome?** When a classifier's answer feeds the `if` condition of a rule or an override, or a `reuse` condition, the pull request's own text can steer that answer. Adding a rule that excludes authors limits what a steered answer can change.

**Was an old approval from Claude still counted?** Claude's approving review is posted on one commit, and GitHub can go on counting it until it's dismissed. Approvals normally requests the dismissal when it evaluates the next push, but GitHub can refuse. On branches that require approvals, enable **Dismiss stale pull request approvals when new commits are pushed** or **Require approval of the most recent reviewable push**.